**Promoting or rolling back with `served_version_id` (Plugins API)**

`POST /v1/organizations/plugins/{plugin_id}` is the Plugins API request that chooses which version of a plugin members are served. The Plugins API is available to Claude Enterprise organizations only. In a release pipeline, you promote a newly uploaded build by sending this body:

```json
{"served_version_id": "<the new version's ID>"}
```

A rollback uses the identical request with the ID of an earlier version in place of the new one.